**Q: My repo has an `AGENTS.md` and no `CLAUDE.md`. Claude Code uses it by default, correct?**

Correct. The built-in `agents-md` mod, a hooks-based plugin shipped inside Claude Code, treats `AGENTS.md` as project instructions according to one option:

- `claude-md-or-agents-md` (the default) loads it where the project has no `CLAUDE.md` of its own.
- `claude-md-and-agents-md` loads it beside `CLAUDE.md`.
- `managed-only` drops the project's and the person's instruction files and keeps the organization's.
- `claude-md` uses `CLAUDE.md` alone, as the engine reads it.

A loaded `AGENTS.md` is placed and framed exactly as the engine places `CLAUDE.md`, and nested ones are loaded on a `Read`.